**Smaller agent requests on AWS, Google Cloud or Foundry**

A team calling Claude through Microsoft Foundry, Claude Platform on AWS, or Claude Models on Google Cloud (Anthropic managed) can avoid re-uploading a long conversation on every turn, just as a team on the Claude API can. These four platforms support the same beta feature in the Messages API: message threads, enabled with the `thread` parameter and the header `message-threads-2026-08-12`. None of the four lists it beyond beta.